A permission error on the transcript file gets reported at different times on different platforms. On macOS and Linux, Claude Code warns as soon as the first write fails, just as it does for a read-only filesystem, a full disk, an exceeded quota, or a path longer than the filesystem allows, since none of these clear by themselves. On Windows, the failures must repeat over at least one minute first, which is the rule for most remaining errors too. In each case the notice is `Transcript writes are failing`.